While sorting the afternoon queue, an agent at a payroll software company realizes that a bookkeeper's complaint about blank reports matches a ticket opened yesterday by someone else. The bookkeeper, though, mentions a browser detail that nobody had recorded. Simply closing her message would lose it.

The ticket-triage skill in Anthropic's customer-support plugin lists four actions for when a duplicate is found. Link the new ticket to the existing one. Notify the customer that this is a known issue being tracked. Add any new information from the new report to the existing ticket. Bump priority if the new report adds urgency, such as more customers being affected.

Following those steps, the bookkeeper hears that the problem is tracked, her browser detail joins yesterday's ticket, and the priority rises if her report adds urgency.